**Choosing the picker's models yourself**

To decide exactly which models appear in the picker, instead of taking the ones discovered from your LLM gateway, you can give Claude Desktop on third-party (3P) a list of your own. Write the IDs in the form that your gateway expects, including any routing prefix: a LiteLLM-style gateway, for example, may expect `bedrock/us.anthropic.claude-opus-5`. The configuration key that holds this explicit list, and that takes the place of discovery once it is set, is `inferenceModels`.